A facilities planner is moving a subsidiary into a new building. Its meeting rooms, held in a Zoom sub account, must be refiled under the new address, and she needs an inventory of the hardware in them.

Zoom's classic OAuth scope `room:master`, the named permission for viewing and managing a sub account's Zoom Rooms information, covers both jobs. According to the classic scopes reference in the Zoom plugin (anthropics/knowledge-work-plugins), its location APIs include Add a location, Delete a location, Change a Zoom Room's location and Change the assigned parent location. It also lists APIs to get and update the location structure, location profiles and location settings.

On the hardware side, the scope includes List Zoom Room devices, along with Create a device profile, Get a device profile, Update a device profile and Delete a device profile.